Ngozi handles customer support for a language-learning app and has never worked with developer tooling. A colleague suggests that she look at the app's screens from inside Claude, and she assumes this means asking engineering for a secret token and installing something on her laptop.

Neither step applies to the Revyl plugin for Claude. Revyl's listing in the Claude marketplace says that no API key or local install is needed. The connection has two parts: the user signs in with a Revyl account, then chooses the organization to connect.

For Ngozi, that means opening the Revyl listing, selecting "Add to Claude," signing in with her Revyl account and picking her company's organization. After that she can list the organization's apps and open the map of an app's screens and flows in Revyl Atlas, the team's shared record of how its software behaves.